**Updating Claude's instructions after turn ten on Bedrock**

*Chatty question from a game developer:* So my text adventure runs on Amazon Bedrock, and when the player enters a new area I'd love to hand Claude fresh rules without restarting the chat. What's this called, and does it work everywhere?

The feature is mid-conversation system messages. On `bedrock-runtime` it's available through the InvokeModel API, and only on select models. Claude Sonnet 5 doesn't have it. If your model lacks support, you have two ways forward: migrate to a supported model, or put the instructions in the top-level `system` field. If the game currently uses the Converse API, note that Converse accepts system instructions through its top-level `system` parameter; adding system instructions in the middle of a conversation means calling InvokeModel.